**Go SDK v2: one fix for requests and another for responses?**

*My code uses the old text block enum when I build Managed Agents params, and similar enums when I inspect what comes back. Same repair in both places?*

They differ. The Claude Go SDK v2 (API version `2026-10-21`) removed single-member enum types such as `BetaManagedAgentsTextBlockType`, together with constants such as `BetaManagedAgentsTextBlockTypeText`. On the request side, remove the `Type:` line, because the omitted field marshals as its one value:

```go
anthropic.BetaManagedAgentsTextBlockParam{
	Text: "Hello Claude!",
}
```

On the response side, compare the field against its string value:

```go
switch event.Type {
case "agent.message":
}
```

This applies to required fields that can hold one value. Optional fields keep their enums.